A benefits manager whose employer is considering Curative's health plan knows that the insurer uses agents to sign doctors. She asks whether agents will also reach the service that helps employees find their way through care.

That was the company's stated next step. According to the November 10, 2026 claude.com article on Curative, part of the "How startups build with Claude" series, Curative planned to bring agents to care navigation. The aim was to extend the reach of the 130 people who guide and coach its members.

At that date care navigation was a plan. The agents described as already working handled other jobs: Gwen negotiated provider contracts, Brad helped sell the plan to employers, and human-agent teams answered emailed or faxed claims disputes. Curative reported more than 165,000 members as of December 2025.